Candidate lists of 18, 9, 4 and even 2 documents reached the Claude re-ranker during the recorded Level 3 run of the July 2024 Claude Cookbook guide to retrieval augmented generation. The counts are visible because the Python function `rerank_results` prints `len(results)` for each query. Re-ranking code has to cope with such short lists, since the vector search often returned less than it was asked for. The requested number was 20, the default of the `initial_k` parameter of `retrieve_advanced`.